To stop members of a third-party (3P) Claude Desktop deployment from bringing in their own plugin marketplaces or uploading their own plugins, an administrator has to switch two keys off explicitly, because unset keys have no effect. Once they are off, the app hides the add options and refuses attempts to add. Released on 2026-08-25 in v1.37937.0, the keys are `userPluginMarketplacesEnabled` for marketplaces and `userPluginUploadsEnabled` for uploads.